Requests that relied on Claude Opus 5.5's default of `medium` step up to `high` once the model ID becomes `claude-fable-5-2`. Nothing fails, so the only signs are differences in spend, response time and output. To control the level on Claude Fable 5.2, compare the levels again on your own evals after writing the `effort` parameter into each request explicitly.